`exceeds limit 100` is a message in the log of a Claude Enterprise MCP tunnel client that the client's diagnostic command, `doctor`, doesn't flag: each check still passes. The same is true when the tunnel is at capacity. So if `doctor` passes and the tunnel client never connects, check both cases: search the log for that message, and find out whether the tunnel has reached capacity. For a research preview tunnel, this advice applies on release 3.0.0 or later.